To exercise HTTP handling, SSE decoding, the stream wrapper, response headers and accumulation together, tests in the Anthropic SDKs pair a mock transport with the SDK's real streaming entrypoint. The mock transport plays back a recorded raw streaming response, and the real entrypoint reads it. That recording is the `<case>.txt` file of the shared accumulator fixtures, documented in `fixtures/README.md` of anthropics/anthropic-sdk-php.